**Reproducing Claude's sandbox on a local machine**

A developer who wants to test a script under conditions like those Claude will face should match Linux on x86_64 (AMD64) with Python 3.11. The test should also respect the ceilings: memory use within 5 GiB, files within 5 GiB of workspace storage, and a single CPU. These figures describe the Python-focused container of the code execution tool, which runs Claude's code in the Claude API.